Overnight, a regional bus operator's timetable generator hung on one PDF-rendering command that Claude had requested. It ran under the developer's own account, had no time limit, and left no record of what had been executed. The renderer's warnings never reached Claude either.

With the Claude API bash tool (`bash_20250124`), the application runs each command itself. For an input of `{"command": "<string>"}`, the handler executes the string and returns stdout and stderr combined in its `tool_result`, so warnings travel back along with normal output.

That string is untrusted model output, which sets the conditions for running it:

- Execute it in a container, a VM or a restricted user account. Anthropic hosts no sandbox for this tool.
- Set timeouts and resource limits.
- Log every command.
- Permit only executables on an allowlist and reject shell operators (`&&`, `|`, `;`, `` ` ``, `$()`); a blocklist is not sufficient.